**Troubleshooting: a Claude Code skill is not doing what you expect**

*Symptom.* You wrote a skill for Claude Code, meaning a SKILL.md file of guidance that Claude Code should read automatically when a request matches, but the results do not reflect it.

*First, name the kind of problem.* Issues with Claude Code skills can be sorted into four groups:

1. Triggering issues
2. Loading issues
3. Priority-conflict issues
4. Runtime issues

*Then use the diagnostic tools.* Two tools serve for diagnosing these issues. One is the skills validator. The other is this command:

```
claude --debug
```

*Check the basics of the file.* A SKILL.md needs valid frontmatter, the metadata block at the top of the file. Creating a skill includes verifying that it loads, so if you skipped that check when you wrote the skill, do it now.

*Review how skills work.* Diagnosis is easier when you know where skills live and how Claude Code matches them to requests. Location is useful background for a skill that does not appear, and matching is useful background for one that does not come into play on the request you had in mind.

*Where to learn more.* The Claude Academy course "Introduction to agent skills" explains what skills are, where they live, and how the matching works. It teaches building a skill from scratch with valid frontmatter and confirming that it loads, and it covers diagnosis with the skills validator and `claude --debug`.